**Q: I've always written throwaway scripts to poke at servers while building them. Is there a reason to use the MCP Inspector for my Python MCP server instead?**

The gain is immediate feedback. The MCP Inspector, included in the Python MCP SDK, lets you exercise a Model Context Protocol server from the browser without writing separate test scripts or connecting to a full application. During development you can use it to:

- iterate quickly on tool implementations,
- test edge cases and error conditions,
- verify tool interactions and state management,
- debug issues in real time.

That short loop helps catch problems early. To try it, activate your Python environment, make sure Node.js 22.19 or later is installed, and run `mcp dev mcp_server.py`.